**Q: Is there any way to turn off the Claude Code version check in the Claude Agent SDK for Python? And is it safe?**

Set the environment variable `CLAUDE_AGENT_SDK_SKIP_VERSION_CHECK`. Claude Agent SDK for Python 0.1.4 added it, and it skips the minimum version validation that runs when the SDK connects to Claude Code. That check arrived in 0.1.1 and warns when Claude Code is older than 2.0.0.

Skipping it was recommended only when Claude Code 2.0.0 or higher is already installed. With an older Claude Code, some functionality may break, so the variable is no fix for an outdated installation. If your version is below 2.0.0, upgrade Claude Code instead.